**Working inside a moved Claude Design project**

A project moved from standalone Claude Design (claude.ai/design) to Claude becomes an artifact. Its files come along, but the interface differs. The project shows one page at a time, with no canvas and no tools for drawing or inserting. The bar at the bottom holds just Comment and Ask Claude, while Pages, Export, and Properties sit at the top.

Navigation runs through the Pages menu. Pages stored in folders, along with other files, appear under All project files, and a project that has no page opens on a blank one with its files listed there. Clicking "…" beside a page and choosing "Delete" removes it permanently. A moved template isn't listed as a template; it arrives like any other project, and duplicating it is the way to start from it.

Links are clicked right on the page, since Play mode doesn't exist here. They pause while Properties or comments are open. Links to files that aren't pages, such as Excel or PDF files, don't open, and neither do some links that jump to a spot on the same page.

Pages built in React or plain HTML open and run, yet the Properties and Code panels can't edit them by hand. Conversion brings back the full canvas and its tools. Someone who can edit the project opens the page and clicks "Convert to Artboards," which some pages replace with "Convert to Slides" or "Convert to Doc." With no button, ask Claude in a chat to rebuild the page as a new design. Both routes produce a new artifact, leave the page untouched, and count toward usage limits. Behavior like sorting may be lost, so try a single page first. The button works best on a computer in Chrome, Edge, or Claude Desktop.